**Jus AI by Jus Mundi (Light Mode): an arbitration research listing for Claude**

Jus AI by Jus Mundi (Light Mode) is a listing in the Claude marketplace on claude.com, where it carries the tagline "AI-powered global arbitration intelligence". It can be added to Claude through an "Add to Claude" button. What it gives access to is Jus Mundi's Light AI mode, which the listing describes as built for speed.

Two names appear in the title. Jus Mundi is the platform, and Jus AI is the name attached to the agentic intelligence that the platform uses. In Jus Mundi's own account, the platform brings two things together: the world's largest curated arbitration database and Jus AI's agentic intelligence. The company says that this combination helps users do three kinds of work, which are analyzing cases, identifying winning arguments and delivering verified citations. It adds that this help extends across multiple jurisdictions and languages.

The field that Jus Mundi serves is international arbitration, and it calls itself "the only platform purpose-built for international arbitration". It says that users can find the right precedents faster with the platform and can build stronger legal strategies. Both the claim to be the only such platform and the claim about the size of the database are Jus Mundi's descriptions of itself.

The listing's tool list is short. Jus AI by Jus Mundi (Light Mode) provides a single tool, named `legal_research`.